**My agent's conversations get huge. Is there a way on the Claude API to drop only some of the old stuff instead of everything?**

Yes, the feature is called context editing, and it is in beta on the Claude API. It selectively clears specific content, such as old tool results or earlier thinking blocks, from the conversation history as that history grows.

Lower cost and staying within context limits are two of the benefits. The third is curation of what Claude receives. Context is a finite resource with diminishing returns, and irrelevant content degrades the model's focus. An agent that read many files early in a task may be carrying material that no longer helps it, and context editing gives you fine-grained runtime control over removing that material.